A missing email address does not mean that an agent owns a cloud session. In the Claude Enterprise Compliance API's remote session records, a person who has left every organization readable by the key still appears as the owner by ID, with `email_address` set to `null`. Classification therefore depends on which ownership field is populated. A `user` object indicates a human owner, a `cagt_`-prefixed `agent_id` indicates an agent owner, and a session never has both.